**Scope of the Admin API procedure for CMEK**

The Admin API procedure for a customer-managed encryption key (CMEK) consists of three calls, which create the external key, validate it, and attach it to a workspace, and it applies to Claude Platform. Three products are outside its scope: Claude Enterprise, Claude Platform on AWS, and Claude Models on Google Cloud (Anthropic managed). An organization on any of those follows the CMEK setup steps for its own platform.